Picture an agent on `claude-opus-5-6` with two custom tools, `run_tests` and `deploy`. The tests were answered with a running result (a `tool_result` with `status: "running"`) and haven't finished, yet Claude can already call `deploy`. If a deploy must wait for passing tests, the code behind `deploy` has to verify that itself instead of leaving the order to Claude. A payment that needs an approval calls for the same guard. This is the main safety concern with async tools on the Claude Messages API, where Claude continues working while a call runs.